**Claude returned some content. Is the turn finished or not?**

*I call the Claude Messages API with tools, and I can't tell from the content blocks whether I should send another request.*

Read `stop_reason`, a top-level field on every response in the loop. A value of `"tool_use"` means Claude has called one of your tools, so your code owes the API another request that carries the result. A value of `"end_turn"` means the loop is over.

```json
"stop_reason": "tool_use"
```

```json
"stop_reason": "end_turn"
```

The Messages API can return other stop reasons besides these two. Code that treats every value other than `"tool_use"` as if it were `"end_turn"` would mislabel those cases, so compare against each value explicitly.